A university events coordinator has to write up last week's streamed guest lecture. The department head wants figures on the audience and on messages, and the newsletter editor wants the speaker's words in writing so that quotations are accurate.

The Restream plugin for Claude, a marketplace plugin for managing live streams, includes tools for both requests. Two are for event analytics:

```
get_event_analytics_messages
get_event_analytics_viewers
```

Two more are for transcripts, the written text of what was said:

```
get_event_transcript
list_event_transcriptions
```

For the department head, the analytics pair separates viewers from messages, with one tool for each. For the editor, `list_event_transcriptions` lists an event's transcriptions and `get_event_transcript` gets a transcript. Each of the four names contains `event`, and the lecture is the event she would ask about.